Port a streaming app from Python to TypeScript and a Claude Haiku 5.5 refusal may stop being retried. Python, like Go and PHP, retries such a refusal in a stream only if no output has arrived yet. TypeScript, along with C#, Java, and Ruby, never does. The underlying cause is that Haiku 5.5 refusals have no credit token. This split applies to client-side fallback, the beta SDK middleware for resending refused Messages API requests, so inspect the stop reason after streaming.